**Case study: a sensible rubric that graded the wrong thing**

Imagine a developer building an eval for an email-drafting app on Claude with the `/claude-api build-eval` workflow. A judge model scores each draft against a rubric. Two of its lines are "addresses every point in the request" and "leaves no question unanswered." Neither looks objectionable.

The developer grades five pilot cases and gives the app owner `report.html`. This step exists because a rubric's flaws may not show in its text. Only actual grades, read next to actual outputs, reveal what it rewards.

The report is the full viewer, so the owner opens the Transcripts tab. For each case it lays out the whole exchange, from system prompt through every tool call and result to the model's response, together with the grade and the judge's reasoning. In the lite report, the route would have been the trace-file link on each per-case row.

Four grades match the owner's view. The fifth gives top marks to a rambling draft, and the judge's reasoning credits its thoroughness under both lines. The two criteria were measuring one quality, coverage, and counted it double. A check for criteria that score the same underlying thing would have flagged the pair.

Four out of five does not pass. When the owner would have scored even a single case differently, the grading method is not ready. The developer merges the two lines, grades a fresh batch, and repeats until the grader and the owner agree. The step ends when the owner explicitly approves the final rubric.